Relay mode is the setup recommended by `skill.md` in the MCP server (TypeScript) quickstart for Claude Managed Agents, found at `managed-agents/mcp-server-typescript` in the anthropics/claude-quickstarts repository. It is a block of text placed in a Project's custom instructions. The text tells the frontend Claude, meaning the Claude the user types to in the chat client, to pass messages to a backend Managed Agent through the `managed-agents` MCP tools. According to the guide, a frontend Claude given no such guidance will try to answer the user itself instead of relaying.